**It's the 10th of the month and I send only a start date of the 1st. Where does my Claude usage report stop?**

At the current time. When you omit `ending_at`, the Usage and Cost Analytics API (beta) picks whichever comes first: now, or 31 days after `starting_at`. Nine days into the range, "now" is earlier. Had you started several months back, the range would instead close 31 days after `starting_at`.

That default is unavailable once you set `time_bucket_width` (`1m`, `1h`, or `1d`), because `ending_at` is then required. Whatever end you supply is exclusive, so the range runs up to that instant without including it. Requests grouped by claude.ai project or project tag have separate rules for `ending_at`.